**Almost out of budget while the score climbs**

An eval score that is still rising as the budget runs low is a reason to raise the question of an extension. An obvious idea for the Claude-powered app that nobody has tried yet counts the same way. In both cases `/claude-api hillclimb` tells the user and offers to go further, since it treats the budget as a guide and not as a wall. This judgment belongs to the decision that closes every round, where the loop checks the stopping condition agreed in the plan.